"Long Running Agents: How Outtake built a cyber investigator on Claude", a webinar on claude.com, lists three topics for viewers to learn. The first is how Outtake uses Claude to autonomously investigate and map threat infrastructure at scale. The second is practical patterns for building long-running agents that handle complex, multi-step workflows. The third is the lessons learned from shipping agentic security workflows in production.